**Handing a conversation to a partner company's Claude account**

*We start chats on Claude Mythos 5.2, then a partner continues them from their own account using the full history. Will the thinking blocks make their requests error out?*

Their requests will succeed, but the model may never see that reasoning. Thinking blocks from Claude Mythos 5.2 and Claude Fable 5.2 are account-bound: they work in the account that produced them or in an account linked to it, and nowhere else. When any other account sends one, the API removes the block before it reaches the model and carries on with the request. Unless your partner's account is linked to yours, a successful response on their side doesn't mean your thinking blocks were used.